**Q: I came across something called Find Your Great on the Claude marketplace. What does it actually do?**

Find Your Great builds a record of what a person has accomplished out of the work they already do. It connects to Slack, GitHub, Linear and the person's meetings, and from those it works out three things: what they worked on, what they decided, and what changed as a result. Its Claude marketplace listing carries the tagline "Understand your work impact — ask about what you actually did, decided, and changed." The marketplace entry is a connector that lets Claude read that record, so the user can put questions about their own work to Claude.